Anthropic's `k12-lesson-plan-creation` skill tells Claude to set a height on every row someone writes in on a printed Design page, because a row left to size itself around empty cells collapses to almost nothing. A student's cell gets about an inch and a half, up to two inches for the youngest students. Rows on the observation grid, part of the template a teacher writes on during class, get 1+ inches. The observation grid starts a page of its own, and its rows share that page.